**Shutting down an async tool loop on the Claude Messages API (Python)**

Async tools on the Claude Messages API let an application answer a slow tool call immediately with a running result and deliver the final output later as a late result. A loop built this way can stop while background work is unfinished, so it needs a cleanup step. Anthropic's Python tutorial loop, whose slow tool `run_tests` tests one package, puts that step in a `finally` block. Cleanup therefore happens even after a failed request or an error during a wait.

```python
def end_running_calls() -> None:
    unsent = take_finished(0)
    stopped_text = (
        "This tool call was stopped before it finished. Its outcome is unknown."
    )
    for tool_use_id in running:
        unsent.append(
            {
                "type": "tool_result",
                "tool_use_id": tool_use_id,
                "content": f"{packages[tool_use_id]}: {stopped_text}",
                "status": "failed",
            }
        )
    running.clear()
    packages.clear()
    stop.set()
    executor.shutdown(wait=False, cancel_futures=True)
    if unsent:
        add_results(unsent)


try:
    run_loop()
finally:
    end_running_calls()
```

The names here belong to the program, not the SDK. `take_finished(0)` gathers final results that the loop never sent. `running` tracks unfinished calls, and `packages` maps each call to its package name. Every unfinished call receives a `tool_result` with `"status": "failed"`. The `stop.set()` and `executor.shutdown(...)` lines halt the background work, and `add_results` writes the collected results into the `messages` history.

Each failure text starts with the package name. That follows a general practice for async tool output: repeat whatever identifies the work, including in errors. The normal output of `run_tests` opens with the package name too.

Nothing in this function calls the API. The tutorial program exits afterward and discards `messages`, so these results have no effect there. They become useful in an application that stores the conversation and sends it again later. Such an application should save `messages` immediately after the cleanup ends the calls, even when the loop itself failed.